**Keeping tool triggering conservative**

*I was told system prompts can only push Claude toward more tool calls. I want mine to stay restrained. Am I stuck?*

You aren't, because the steering works in both directions. In the Claude API, with `tool_choice` at its default of `{"type": "auto"}`, Claude chooses each turn between a tool call and a direct reply, and the system prompt influences that choice. To keep triggering on the conservative side, include a line like this one:

```text
Use your judgment about whether to call a tool or respond directly.
```

Compare it with `"Always call a tool first before responding."`, which pushes Claude strongly toward tools. The judgment wording leaves Claude free to answer directly where a call isn't warranted.